**Sorting a mixed fleet by session type**

Amara is drawing up a deployment checklist for a biotech company that uses Claude apps gateway, the self-hosted service between Claude clients and the model provider. Its machines have client-side managed settings, and people work in different ways. She needs to know who requires `parentSettingsBehavior: "merge"`, the opt-in that keeps Claude Code from ignoring the settings Claude Desktop passes when launching it.

The session type decides:

- Scientists running Cowork sessions in Claude Desktop need the opt-in.
- Engineers using the Code tab under a gateway `cli` policy need it too.
- For a Code tab session over SSH, the key goes on the remote host, so Amara adds the lab's compute server to her list.
- Developers who sign in through `/login` don't need it, because each of those sessions fetches its policy from the gateway.

Fleets whose `policyHelper` supplies managed settings can't use the opt-in.